**I want to build and ship something on Val Town with Claude's help. My understanding is that the Val Town plugin comes with both a server and some skills in one package. Is that correct?**

It is. The Val Town plugin listed on the Plugins page of the Claude marketplace (claude.com/marketplace/plugins) is for building and deploying on Val Town, and its description says that it bundles two things. One is the Val Town MCP server. The other is a set of platform skills, meaning skills about the Val Town platform itself. The areas that the listing names for those skills include HTTP vals, cron/intervals and SQLite, and these three are only part of its list.